In `messages`, the `compaction` block sits at the very start once on-demand compaction (Claude API beta, header `compact-2026-09-04`) has produced it. The block is a signed summary that stands in for the messages it covers, so the application removes those. The next user turn comes after it, and Claude receives the summary at the spot the removed messages used to occupy.

```json
"messages": [
  {
    "role": "assistant",
    "content": [
      { "type": "compaction", "content": "Summary of the conversation: ...", "signature": "EuYBCkQY..." }
    ]
  },
  { "role": "user", "content": "Next, name the fields for Ingredient." }
]
```